"Whose price do we pay?" asks a procurement officer at a hotel chain that is trialing a guest-review reply tool. The chain already buys Claude usage from Anthropic and wants the tool's usage to land on that same account.

Linked billing does this. It is a beta feature of Claude Platform OAuth on the Claude API, and it lets a product's customers pay through their own Claude organization. The tool's back end marks the requests that the hotel chain pays for. Anthropic bills those marked requests to the chain's organization rather than the developer's, and the chain's own rates apply.

For the details of how a customer is charged, the developer can point the officer to the [Linked Billing Beta Terms](https://www.anthropic.com/legal/linked-billing-terms). Requests that the back end doesn't mark as customer-paid remain the developer's to pay.